A logistics company runs its shipment-tracking assistant on Claude through two routes: Amazon Bedrock for one region and Claude in Microsoft Foundry for another. The lead developer wants to know whose documentation explains how long request data is kept on each route.

The answer depends on who acts as the data processor. Anthropic fills that role on four platforms: the Claude API (`api.anthropic.com`), Claude Platform on AWS, Claude Models on Google Cloud (Anthropic managed), and Claude in Microsoft Foundry. On Amazon Bedrock and on Claude Models on Google Cloud (Google managed), the cloud provider is the data processor.

For the Foundry deployment, the developer therefore reads Anthropic's API data retention documentation. For the Bedrock deployment, the equivalent controls are described in Amazon Bedrock's own data retention and compliance documentation. Claude Platform on AWS and Amazon Bedrock fall on opposite sides of this line, so the exact platform name matters.